Claude Opus 5.6 shares its prices, rate limits and default effort with Claude Opus 5.5. For that reason, most steps for migrating from Claude Opus 5.5 to Claude Fable 5.2 also apply to it, with `claude-opus-5-6` as the ID replaced by `claude-fable-5-2`. One test can be skipped. The prefix check fails requests that edit earlier turns and then send thinking blocks back, and code that passes it on Claude Opus 5.6 needs no retest, since Claude Fable 5.2 checks for the same edits.